**Q: The core of my app works and is tested. How do I add features with Claude Code without the project sprawling?**

Expand the scope gradually. Anthropic's guide on scaling agentic coding says that once core functionality is working and tested, you add new requirements incrementally, asking Claude Code to write tests for each new feature first and then implement it. According to the guide, this prevents scope creep and maintains code quality. It also suggests taking advantage of the command-line workflow with focused commands, such as "write tests for user registration" followed by "implement the registration logic to pass these tests," rather than one massive "build everything" request.